**Finding the memory store that a dream wrote**

Seeing a result store's ID on a dream does not mean the result is ready; the contents are complete only once `status` is `completed`. A dream is the Claude API's beta job, created with `POST /v1/dreams`, that reorganizes memory from past sessions. No ID is listed during `pending` or the first moments of `running`, and a failure or cancellation that early can leave it unlisted. When it appears, it names a new store (`output_behavior` of `create_new`) or the input store (`update_existing`). Read it from `memory_store_id` in the one-item `outputs` array, which until then looks like this:

```json
"outputs": []
```